Before recommending any add-on to his colleagues, Kenji, the IT lead at an architecture firm, writes a short summary of how much it covers. This week the request concerns contract handling in Claude, and he needs a count of the available functions and the areas they touch.

The Docusign plugin's page in the Claude marketplace lists 24 tools. They cover users and accounts, envelopes, templates, recipients, reminders, agreements and workflows. Kenji can illustrate each area with a name from the list:

- users and accounts: `getUserInfo`, `getAccount`
- envelopes: `createEnvelope`
- templates: `getTemplates`
- recipients: `listRecipients`
- reminders: `sendReminder`
- agreements: `getAllAgreements`
- workflows: `triggerWorkflow`

The full list runs from `getUserInfo` to `getWorkflowInstancesList` and appears under the heading "Tools" at claude.com/marketplace/plugins/docusign, so Kenji can check his count of 24 there.